**Why did my server never see a large upload?**

*A colleague attached a huge file on claude.ai and it got rejected, but my file check server logged nothing. During shadow mode, big files went through. What's going on?*

Both results are expected. File checks, a beta Inference hooks feature for Claude Enterprise, apply your organization's size limit first. A covered file over that limit gets no file frame (the request to your AI security server), so there is nothing to log, and Anthropic refuses it by default. Three situations lift the refusal: shadow mode, an upload outside the rollout percentage, and the **Allow with no check** setting. In those cases Anthropic doesn't refuse the oversized file, and your server still receives no file frame for it.